**Post-batch report of the internal-investigation skill**

The internal-investigation skill in Anthropic's claude-for-legal employment-legal plugin tells Claude to issue a report after processing each document batch. It gives four counts: documents reviewed, documents surfaced, documents logged as nothing significant, and new evidentiary gaps. It then lists each surfaced item with a one-line description and the pull criterion that triggered it. The template is:

```
Document review complete.
Reviewed: [N] documents
Surfaced: [N] as potentially significant
Logged as reviewed / nothing significant: [N]
New evidentiary gaps identified: [N]

Surfaced items:
[list with one-line description and which pull criterion triggered]
```